Nadia manages a compiler-tools migration and hears an engineer argue that separating out-of-memory failures from bad-input failures is pedantry, since the test suite is green. She wants evidence that the distinction has ever mattered.

The Claude Code Migration Kit's `templates/RULEBOOK.md` reports a case under its error-recovery rule. That rule says allocation-failure returns, which abort the operation, and structural-error returns, which record the error and return the original's partial result, must not share one target construct. According to the template, the kit's Run 2 collapsed the two and got wrong error positions. The rule sweep that followed fixed three more sites that no test covered. Nadia can show her engineer that in Run 2 the tests alone missed those three sites, which were fixed by the sweep.